# Four mistaken assumptions about Claude Models on Google Cloud (Anthropic managed)

Claude Models on Google Cloud (Anthropic managed) is the Claude API operated by Anthropic and reached through a Google Cloud project. These beliefs about its account setup sound reasonable but are wrong.

**"Setup attaches our project to the Anthropic organization we already have."** It does not. The setup steps create a new Anthropic organization for the Google Cloud project, separate from every organization that the company already holds. That remains true when the existing one is a Claude Enterprise organization.

**"We can sort out our discount after launch."** Discounts can't be applied to past usage. A customer with an existing discount should talk to an Anthropic or Google Cloud account representative before the first setup step.

**"A second project starts again at the Marketplace purchase."** Setup consists of four steps:

1. Subscribe in Google Cloud Marketplace.
2. Enable the services.
3. Set up the Anthropic organization.
4. Open the Claude Console.

An additional project skips only the first of these. In that project, begin at step 2 and continue through steps 3 and 4. Enabling the services is therefore not the whole job.

**"An empty Usage page means that our first call wasn't counted."** Usage data can take a few minutes to show up in the Claude Console. If the Usage page has no data after your first API call, wait a few minutes and look again.